**Getting a bare JSON load summary from mcpdo**

A script that parses MCP Inspector load results from mcpdo receives the summary object itself, not wrapped in the CLI's `{ "result": … }` envelope, and no progress lines are sent; that is what `--format json` gives. Leaving the format at `text` yields the readable table, with progress on stderr. Either way, exit status `10` after the summary signals a breached threshold or baseline, with the same envelope `code` as in the CLI. Every load flag except `--load-workers` and `--output` is available on `mcpdo tools/call --load`.